**A stock figure changed since turn one: where does the update go?**

An inventory agent on the Claude API received "stock: 140" from a tool in its first turn and reasoned about that number. Later the figure is out of date. Overwriting the old tool result in `messages` is the wrong fix, since Claude's thinking blocks from that turn are tied to the content that came before them. The fresh figure belongs at the end of the history, in a new message. This link between a thinking block and its preceding content is called preserved thinking.